# Prompt Review: A Landing Page Request in Claude Design

A product manager shared a draft prompt for Claude Design, which pairs a conversation with a canvas where Claude generates a working design. A colleague reviewed it.

**Draft**

> Make a landing page.

**Review comments**

*Check it against four elements.* A good prompt names the goal (what is being built), the layout (how things are arranged), the content (what information appears) and the audience (who will use it). The draft gives a partial goal and nothing else. Claude asks clarifying questions when it lacks information, but being specific up front is what gets good results.

*Suggested rewrite:*

> Build a landing page for our new API product with a hero section, code examples, and pricing. Stack them in that order. The readers are developers evaluating the product.

*Place the prompt correctly in the workflow.* Describing what to build is the fourth step of the typical flow. Before it come starting the design from a conversation or the Artifacts tab, attaching or importing a design system (brand colors, typography and component patterns), and adding context such as screenshots or a codebase. After it come reviewing the canvas, refining through chat, direct edits or inline comments, and exporting or sharing.

*Plan the path to code.* The draft's author intended to send engineers a screenshot of the final page. Claude Design has a direct route: open the menu under the design's name and choose "Hand off to Claude Code." Claude Code then continues from the existing design work rather than starting over from a screenshot.